When an AI agent places a phone call, someone has to carry the conversation. One Claude marketplace connector leaves the choice open: a built-in AI can hold the conversation, or the user can drive the call with their own webhook (an endpoint they operate), and full transcripts are available as well. The call tools, including `make_call`, `make_conversation_call`, `get_call` and `list_calls`, belong to AgentPhone.